`content` on a Claude refusal contains nothing but model output when the fallback credit token (beta) can continue the response; the explanation goes to `stop_details.explanation`. Prepare `content` for the retry in this order:

1. Drop every client `tool_use` block that has no `tool_result`.
2. Drop a `fallback` block left by an earlier server-side fallback. Keeping it requires a `server-side-fallback` beta.
3. If a `text` block is now last, strip its trailing whitespace.